`shopping_tools.py`, in the `shopping_agent_sdk` package of `anthropics/commerce-agents`, registers the shopping agent's tools for the Claude Agent SDK. It takes every contract in `shopping_agent.tools.registry` apart from `load_skill`, with descriptions and schemas, and runs each call through `ShoppingToolExecutor`. The options put those tool names on an allow-list under the permission mode below, and `Skill` is the only built-in tool they mount.

```python
permission_mode="dontAsk"
```